"Half of our pipelines are in Nextflow and the other half are in Python," a computational biologist at a crop research group tells her new teammate. "Can I run both kinds while I'm working in Claude, or do I have to switch to another window?"

The LatchBio listing in the Claude marketplace addresses both parts of her question. It offers the Latch MCP, a connection between Latch and Claude, and it states: "Run serverless bioinformatics pipelines written in Nextflow or Python without leaving Claude."

By LatchBio's description, then, both of her languages are covered, since Nextflow and Python are the two that it names. The pipelines are described as serverless, and she can run them from within Claude. The way in is the "Add to Claude" link on the LatchBio listing.